Graphify's plugin for Claude connects Claude to a Graphify workspace for assessing change impact, locating tests and recalling repository knowledge. Its list of 24 tools includes these nine:

```
graphify_impact
impact_and_risk
graphify_tests_for
recall
remember
memories_about
list_repositories
list_workspaces
set_workspace
```

Of the nine, only `graphify_impact` and `graphify_tests_for` carry the `graphify_` prefix.